**Q: Which steps go in the job for the claude-code-security-review action?**

The Quick Start workflow in the action's README uses two steps, in this order:

```yaml
    steps:
      - uses: actions/checkout@v4
        with:
          ref: ${{ github.event.pull_request.head.sha || github.sha }}
          fetch-depth: 2

      - uses: anthropics/claude-code-security-review@main
        with:
          comment-pr: true
          claude-api-key: ${{ secrets.CLAUDE_API_KEY }}
```

First, `actions/checkout@v4` checks out the code, with `ref` set to `${{ github.event.pull_request.head.sha || github.sha }}` and `fetch-depth` set to `2`. Second, `anthropics/claude-code-security-review@main` runs the security review. That step sets `comment-pr: true`, which makes the action comment on the pull request with its findings, and passes the Claude API key through `claude-api-key`, read from a secret named `CLAUDE_API_KEY`.